**When the lead gift has a ceiling**

Most of the weight in a fundraising campaign's donation tiers sits at the top, so a ceiling on the largest donation, the lead gift, affects all the levels underneath it. An organization that expects its lead gift to reach no more than $250K can see where the pressure shifts by telling Claude about the cap in the Claude app. The way to do this is to ask Claude to redraw the gift pyramid with that constraint.